A tool's `description` field in the Claude API is the text Claude depends on heavily to work out when a tool applies and how to use it. Every user-defined tool has a name, a description and a JSON Schema for its inputs. The description deserves detail, and it should state when to call the tool as well as what the tool does.

```json
{
  "name": "get_weather",
  "description": "Get current weather for a location. Call this when the user asks about current weather conditions.",
  "input_schema": {
    "type": "object",
    "properties": {
      "location": {
        "type": "string",
        "description": "City and state, e.g., San Francisco, CA"
      }
    },
    "required": ["location"]
  }
}
```